A busy restaurant-group owner has never used a content tool and dreads a complicated dashboard. He asks his assistant what he would have to do himself each time.

With Pressmaster, a thought leadership platform that runs on Claude, the steps are kept simple on purpose. There are four:

1. Complete a short interview.
2. Review the drafts.
3. Approve them.
4. Schedule them.

The harder work happens out of sight. Claude reasons over the Twin, Pressmaster's personalized model of the user's knowledge, to write drafts that match the user's own angle. Anthropic's case study describes one user, who works on the technology side of wealth management, logging in once a week, finishing a short session and having content across his channels within minutes.